**Questions and answers on the Claude platform's beta Workspaces API**

**How does a client see an organization's Workspaces, and how does it add one?**
Both actions use `/v1/organizations/workspaces` in the beta organization API. Listing is a `GET` request and creating is a `POST` request.

**Which request archives a Workspace?**
Archiving is done with a `POST` to the Workspace's path followed by `/archive`:

```
POST /v1/organizations/workspaces/{workspace_id}/archive
```

**What roles does `BetaWorkspaceRole` define?**
It defines five:

- `"workspace_admin"`
- `"workspace_billing"`
- `"workspace_developer"`
- `"workspace_restricted_developer"`
- `"workspace_user"`

**Is `"workspace_billing"` a valid `BetaNoBillingWorkspaceRole`?**
No. That type has four values, and `"workspace_billing"` is the only `BetaWorkspaceRole` value missing from it. The four that it accepts are `"workspace_admin"`, `"workspace_developer"`, `"workspace_restricted_developer"` and `"workspace_user"`.

**Are `"workspace_developer"` and `"workspace_restricted_developer"` the same role value?**
They are separate values, and both appear in `BetaWorkspaceRole` and in `BetaNoBillingWorkspaceRole`.

**Which values can `BetaAllowedInferenceGeo` hold?**
This type in the beta Workspaces API is either `"global"` or `"us"`. Those two strings are its only listed values.